**The `src` field of an MCP `Icon`**

`src` is the required field of an `Icon` object in the Model Context Protocol (MCP) specification, revision 2026-07-28. It is a URI pointing to the icon resource and takes one of two forms: an HTTP/HTTPS URL of an image file, or a data URI containing base64-encoded image data. The security rules are narrower than the field's format, because consumers must ensure that an icon URI is either HTTPS or `data:`.